A Model Context Protocol (MCP) server on Streamable HTTP may turn down a request whose required `Mcp-Param-*` headers, the ones mirroring tool arguments, are absent or disagree with the request body. The recommended response has two steps: fetch the tool's current `inputSchema`, then resend the same request with headers built from it. Both steps have SHOULD strength in SEP-2243 (created 2026-02-04, Final, a historical record of the accepted design), and the method used to fetch the schema is `tools/list`.